**Reading the tool list of the Superhuman Docs plugin**

The marketplace page for Superhuman Docs, a plugin for Claude, lists 24 tools. Their names follow a pattern that makes the list easy to learn: apart from three general tools, each name starts with the kind of object it concerns (a document, a page, content or a table) and ends with a word such as create, read or delete. The three general tools are `tool_guide`, `name_match` and `url_convert`.

Documents form the smallest of the object families. There are three document tools: `document_create`, `document_delete` and `document_outline`. Pages have four: `page_create`, `page_update`, `page_delete` and `page_describe`. Setting the two families side by side shows where they match and where they part. Both include a create tool and a delete tool. Only the page family has a name ending in update. The outline tool belongs to documents, while the describe tool belongs to pages.

Content is a separate family, also with four tools: `content_read`, `content_modify`, `content_duplicate` and `content_image_upload`. Its vocabulary differs from that of documents and pages. No content tool name ends in create or delete, and the words modify, duplicate and upload appear nowhere else among the 24 names.

The arithmetic works as a check on memory. Three general tools, three document tools, four page tools and four content tools add up to 14. The rest of the 24 tools in the Superhuman Docs plugin carry the `table_` prefix.